**A customer got unlinked and now we're seeing both 403s and 401s. What should my code expect, and can I keep serving them?**

Both errors fit an ended connection in Claude Platform OAuth Linked billing (beta). After an unlink, a Claude API request that bills the customer returns `403 user_profile_billing_not_authorized`. When the request is sent with the customer's access token, it can return `401 authentication_error` instead, as the connection's OAuth tokens no longer work. Handle both if you use those tokens.

You can keep serving the customer if you're willing to pay. Set `bill_to: "self"`, and the usage is at your own cost rather than the customer's.